**Decision guide: which Poptin skill fits the situation**

The Email Campaigns - Automations.app plugin, listed on the Claude marketplace, divides Poptin email campaign work among named skills. Five common situations map to five of them.

| Situation | Skill |
|---|---|
| Poptin is not connected, or tools are missing | `connect-poptin-campaigns` |
| A newsletter, promotion or announcement needs writing or editing | `draft-poptin-campaign` |
| A campaign needs a template | `apply-poptin-email-template` |
| An existing campaign must be inspected, paused, resumed or deleted | `control-poptin-campaign-delivery` |
| Results need comparing | `analyze-poptin-campaign-performance` |

**Connection trouble.** Use `connect-poptin-campaigns` both for connecting Poptin and for troubleshooting. It covers picking the right MCP (Model Context Protocol) endpoint, account or REST authentication, and it diagnoses missing tools.

**Content work.** Drafts go to `draft-poptin-campaign`, which uses verified sender details and instructs that the campaign never be sent as part of drafting. When the question is which template to use, `apply-poptin-email-template` finds, previews and attaches one from the Poptin gallery or from saved email templates. Edited HTML is not to be discarded in the process.

**Changing a campaign that already exists.** Choose `control-poptin-campaign-delivery`. Its description attaches two cautions to its actions: the campaign's state must not be confused, and delivery must not continue by accident.

**Measuring results.** Comparisons of opens, clicks, delivery, bounce and opt-out metrics belong to `analyze-poptin-campaign-performance`. Link breakdowns and engagement timing are part of its scope.